**Matching by meaning or by exact term**

A hybrid retrieval-augmented generation (RAG) system needs two kinds of matching. Finding text by what it means is done with embeddings and vector databases, and that approach is called semantic search. Finding text that contains the exact term is done with classic text search, which goes by the name lexical search. Anthropic's Claude with Google Cloud's Vertex AI course uses both kinds together.